Linking a stored specimen to the right participant's phenotypic data without revealing who that participant is relies on a code-link supplied to the repository. Storage itself needs two approvals, the participant's and that of local IRBs (Institutional Review Boards), and the de-identified samples could then serve research on a condition's causes, its complications, other conditions that affected individuals are at increased risk for, and better treatment. This Biosample Repository arrangement appears as example wording in Section 10.1.4 of FDA-Clinical-Protocol-Template.md, in Anthropic's clinical-trial-protocol skill.